**Briefing: how the corporate-legal plugin reports its integrations**

*Subject.* The cold-start-interview skill, part of the corporate-legal plugin in Anthropic's claude-for-legal repository, sets rules for how Claude checks and reports the connectors available to the plugin.

*Where the check sits.* In an ordinary run, integrations are handled at the very beginning. Part 0 of the interview covers role and integrations, and the practice-area modules come after it. The run continues with two seed documents, a diligence request list and a single prior issues memo, and with the extraction of categories, thresholds, memo format and AI tool config.

*Running the check alone.* A user who wants only the connection status can pass one flag:

```
/corporate-legal:cold-start-interview --check-integrations
```

Claude is then instructed to leave out the interview, repeat just the Part 0 check named `What's connected?`, and rewrite the `## Available integrations` table in `~/.claude/plugins/config/claude-for-legal/corporate-legal/CLAUDE.md`.

*What the marks mean.* Two symbols carry different levels of evidence when Claude probes a connector.

- ✓ is allowed only when an MCP tool call actually succeeded.
- ⚪ is for a connector that is configured but untested, and it comes with a one-line how-to for confirming the connection.

*The warning.* A declaration in `.mcp.json` is never enough for a ✓. The skill says that reporting success on that basis "misleads users into thinking something is wired up when it isn't." A connector that appears in that file and has not been called therefore receives ⚪.